**The Zoom refresh token after a successful refresh**

A Zoom refresh token that has been used in a successful refresh should be treated as spent, the Zoom plugin's MCP (Model Context Protocol) setup guide says. The stored access token and the stored refresh token are both replaced with the newly returned values. Where tokens are injected through environment variables, `ZOOM_MCP_ACCESS_TOKEN` is updated, and then Claude Code is restarted or the plugin is re-enabled.